**I've seen `download("file_abc123")` and `download(params)`. Which one is right?**

*Two snippets, two signatures. And I expected a `FileMetadata` back, as with uploads. Anthropic Java SDK.*

Both calls are valid. `client.files().download(...)` takes either a file ID string or a params object. The result is not a `FileMetadata`, which is what `client.files().upload(params)` returns. A download gives you a binary `com.anthropic.core.http.HttpResponse`, the type that the SDK uses for API responses that aren't necessarily parsed as JSON.

```java
import com.anthropic.core.http.HttpResponse;

HttpResponse response = client.files().download("file_abc123");
```

In that line, `client` is an `AnthropicClient` and `"file_abc123"` stands for your file's ID. The content is available through `response.body()`, which you can copy to a file or transfer to an `OutputStream`.